**MCP calls that fail until the next minute**

Calls from Claude Managed Agents that require a new MCP access token can fail for the rest of a minute when an organization has asked for too many signed grants. Getting a token with a `wag` credential involves Anthropic signing a grant and exchanging it at the authorization server, and that signing is capped. The cap is counted per organization and per minute. It is the signing limit on workload authorization grants, a beta feature.